Waiving a late fee at a car-rental desk should wait for the branch manager's tap. The developer has the prompt working on a tablet but needs to know what the Python code tells the agent afterward, and in what order.

Claude Managed Agents marks such a custom tool call (a tool the client runs) with `evaluated_permission` of `"ask"` on the `agent.custom_tool_use` event. The client gets the decision and sends it first as `user.tool_confirmation`. Only an approved call is then run and answered with `user.custom_tool_result`. With the Anthropic Python SDK and the developer's own `approved_by_user` and `call_tool`:

```python
approved = approved_by_user(event.name, event.input)
client.beta.sessions.events.send(session.id, events=[{
    "type": "user.tool_confirmation",
    "tool_use_id": event.id,
    "result": "allow" if approved else "deny",
}])
if approved:
    client.beta.sessions.events.send(session.id, events=[{
        "type": "user.custom_tool_result",
        "custom_tool_use_id": event.id,
        "content": [{"type": "text", "text": call_tool(event.name, event.input)}],
    }])
```

When nobody is watching the run, the answer is `deny`.